**Changing the monthly budget we set on a workspace last quarter**

*Our chatbot workspace on Claude Platform already has a monthly cap, and I've been asked to change it and add a heads-up email. The colleague who configured it has moved teams, so I'm lost.*

Both settings are on the Spend limits page of the Claude Console, at `platform.claude.com/spending/spend-limits`. Under **Workspace limits**, pick the chatbot workspace from the dropdown menu. Beside **Monthly spend limit**, click **Set limit** or **Adjust limit** and enter the new cap.

The email alert has a condition: it's available if Anthropic bills your organization directly. In that case, click **Add notification** or **Edit** beside **Email notifications** and choose the spending amount that should trigger the email. The workspace cap can sit below your organization's limit, but it can't raise it.